Inter, Roboto, Arial, and system fonts can be ruled out for Claude Sonnet 5 with one short system-prompt directive. The same directive forbids cliched color schemes (purple gradients on white or dark backgrounds in particular), predictable layouts and component patterns, and cookie-cutter design, the look that users call "AI slop." In their place it asks for animations for effects and micro-interactions, cohesive colors and themes, and unique fonts. The directive sits inside `<frontend_aesthetics>` tags.